A release coordinator named Ingrid needs two things for a handover note about her team's add-on: its full release history, and a closer look at the most recent upload.

The Claude API has one endpoint for each. List Plugin Versions returns a Plugin's versions, newest first:

```
GET /v1/organizations/plugins/{plugin_id}/versions
```

Get Plugin Version retrieves a single version, either one identified by its ID or the Plugin's newest version:

```
GET /v1/organizations/plugins/{plugin_id}/versions/{version}
```

Ingrid uses the first call for the history, reading from the latest version at the top back to the earliest. She uses the second for the close look. The newest version is not always the one members are served: when an organization-owned Plugin's served version has been pinned, later uploads through the API are stored without changing what is served.